The IronFlock plugin for Claude covers five kinds of IronFlock material: devices, apps, alarms, logs and project data. Users work with these through Claude after the plugin has connected to IronFlock in the cloud by browser sign-in. The plugin is listed in the Claude marketplace under the name IronFlock.